During a committee meeting, a partner points at an earnings figure that is higher than the one the company reported and asks the deal team to show how they got there and where each piece came from. A data pack (a standardized Excel workbook of financials) built with the datapack-builder skill from the investment-banking plugin in Anthropic's financial-services repository carries an adjustment schedule that answers this. For every normalization, the schedule documents what was adjusted and why, cites where the data came from, quantifies the dollar impact by year, assesses recurrence risk, and shows the calculation from reported to adjusted figures. The form of the citation depends on the kind of data: page numbers for documents, URLs for web material, and server references for data pulled from MCP servers, one of the inputs that the skill accepts.